For `~/.claude/remote/srv/` and `~/.claude/remote/ccd-cli/` on an SSH host, the rule is that each SSH user removes their own copies. An administrator must not delete them as root. These folders hold the programs that Claude Desktop placed in the home directory for SSH remote sessions before `sshHostProgramsPreinstalled`, the key for preinstalled programs, was turned on. Ask users to remove the copies only after every device that connects to the host has the key on and no work still runs from them.